**Placement and activation of the hipaa-default mod in Claude Code**

A mod is a Claude Code plugin whose behaviour lives in a hooks module, one `register(on, options)` entry that hooks the engine's events. `hipaa-default` is a built-in mod for organizations under HIPAA. Claude Code does not hold a mod's own call, or a settings hook's call, to the rules it holds the model to. `hipaa-default` holds those calls to what an administrator blocked or denied, unless the code is the organization's own.

*Position.* The mod is seated first in the `prepend` tier. It comes ahead of `sec-default`, the built-in mod that keeps an organization's managed settings, tool policy and permission rules out of reach of the plugins a person installs. It also comes ahead of everything listed in `prependPlugins`. From that position, no other hook answers over it and no other hook goes on past it.

*Timing.* The mod is present once the session knows that its organization is under HIPAA. Some sessions know this from the start. Others learn it later, and the mod is in place from the moment they do.

*What counts as knowing.* The organization's answer is not the only thing that seats the mod. Until that answer comes, a record on this machine showing the same login under HIPAA counts as knowing. A mod seated through that record stays until that login's own answer comes without the HIPAA mark.